**Fetching security controls from the shell**

To pull an organization's security control results from a terminal, you need its UUID, a Compliance API key and an API version. Put the UUID in the path, send the key as a Bearer token, and set `anthropic-version`, here to `2026-10-21`. Add no query parameters, because any one of them causes a 400. The resulting curl command calls the Claude Compliance API security posture endpoint:

```bash
curl https://api.anthropic.com/v1/compliance/organizations/$ORGANIZATION_ID/security_posture \
    -H 'anthropic-version: 2026-10-21' \
    -H "Authorization: Bearer $ANTHROPIC_COMPLIANCE_API_KEY"
```